An audit script at a concert merchandise shop flags two containers as out of support. Someone told the script that the vendor's floor is 3.0.0, and the two image versions, `v1.0.0` and `v0.4.9`, are both lower than that.

The script compares the wrong numbers. These are the images for MCP tunnels in Claude Enterprise, and Anthropic's support for them follows the Helm chart version, which is the number a release is listed under. Images that belong to release 3.0.0 or a later release are supported. Release 3.0.0 (December 15, 2026) included the proxy image `tunnel-gateway` `v1.0.0` and the tunnel client image `tunnel-client` `v0.4.9`, so both qualify.

A better check maps each image to its release and tests that release against 3.0.0. Anthropic gives notice before raising the minimum release.